**We're still pinned to `claude-opus-4-5-20251101`. Do we have to upgrade before using web search?**

No. That model supports Claude's web search tool. If you do move later, these Opus, Sonnet and Haiku models support it:

- **Opus:** `claude-opus-5-6`, `claude-opus-5-5`, `claude-opus-5`, `claude-opus-4-8`, `claude-opus-4-7`, `claude-opus-4-6`, `claude-opus-4-5-20251101`
- **Sonnet:** `claude-sonnet-5-6`, `claude-sonnet-5-5`, `claude-sonnet-5`, `claude-sonnet-4-6`
- **Haiku:** `claude-haiku-5-5`, `claude-haiku-4-5-20251001`

Support for the tool is broader than support for dynamic filtering, where Claude filters search results with code before they reach the context window. That feature is available with Claude 4.6 and later models and Claude Mythos Preview, which leaves out your pinned `claude-opus-4-5-20251101`.